An interactive Remote Control session in Claude Code, as opposed to one run in server mode, stays usable in the terminal during a network outage, so you can keep working locally. Until the terminal shows a Remote Control failure, Claude Code keeps retrying and reconnects on its own when the network returns. If a failure does appear in the terminal, wait until the network is back and then follow the steps for reconnecting after a failure.